Changing a setting from a non-interactive Claude Code run takes one name-and-value pair, joined by an equals sign in the form `key=value`. To give `verbose` the value `true`, for instance, the pair is `verbose=true`. In `-p` mode (`claude -p`), the command that receives this pair is `/config`:

```text
/config verbose=true
```